An e-learning company keeps its desired Claude Code configuration in a Git repository: one file per team, plus a fallback for everybody else. After each merge, an administrator copies the changes over by hand, and the developer wants a job to do it.

The Claude Code Managed Settings API (beta) accepts those changes from an Enterprise Admin API key that holds `write:claude_code_managed_settings`. A new team file becomes a create of that group's settings, an edited file a replace, and a removed file a delete. The fallback file corresponds to the default settings, which the scope can set, replace and clear. It can also switch between organization-wide and by-group application and change the group order.

To compare live settings with the repository first, the key also needs `read:claude_code_managed_settings`. Both scopes act only on the organization where the key was created.